Supplying a schema to the Claude API does not make every response safe to parse, because output might not conform when generation ends in an unexpected way. An application using structured outputs therefore needs a check before it reads anything. For schema-constrained JSON, the only acceptable ending is `end_turn`. For the input of a tool marked `strict: true`, the only acceptable ending is `tool_use`. Both values are read from the response's `stop_reason` field.